A code-review bot on the Claude API searches a large repository before commenting on a change. All of its work goes through a shell, and the searches run one after another. The developer would like them to run at once, yet the same shell also publishes commits, and overlapping those would be unsafe.

The bottleneck comes from what the harness can see. The harness is the code that executes Claude's tool calls, and through bash it receives only command strings. It can't tell a parallel-safe `grep` from a parallel-unsafe `git push`, so it must serialize them, running each in turn.

Promoting the searches to dedicated tools changes the scheduling. Read-only tools like `glob` and `grep` can be marked parallel-safe in the harness, which can then run those calls concurrently. Commands that stay in bash, including `git push`, continue to run one at a time.